Claude Opus 4.1 did not retire alongside Claude Opus 4. Anthropic handled `claude-opus-4-1-20250805` separately, notifying developers on June 5, 2026 and retiring the model from the Claude API on August 5, 2026. Claude Opus 4 (`claude-opus-4-20250514`) was paired with Claude Sonnet 4 (`claude-sonnet-4-20250514`) instead: one notice on April 14, 2026 deprecated the two, and both were retired on June 15, 2026. Requests to any of these three retired models fail. Dates on partner-operated platforms, such as Amazon Bedrock, can differ.